During registration week, a university's system schedules office-hour meetings in bulk, and Zoom begins answering some calls with `429` and others with server errors. Aisha, a campus IT developer, does not want those bookings dropped.

For a Zoom REST `429` or `5xx` response, the fallback matrix in the Zoom plugin's reference "Distributed Meeting Creation and Event Processing with Fallbacks" (GitHub repository anthropics/knowledge-work-plugins) names retry with backoff as the primary response. The fallback is to queue the command for delayed retry. The reference's example `backoff` function grows the wait exponentially up to a maximum and adds random jitter. Its example create worker shows the delayed retry, requeuing a failed job with an incremented attempt count:

```ts
const delay = backoff(job.attempts, 500, 60_000);
await queue.retryLater({ ...job, attempts: job.attempts + 1 }, delay);
```